**Getting a reasoned pass/fail grade for each RAG answer**

To decide whether a Retrieval Augmented Generation (RAG) pipeline answered a question properly, a second model can check the pipeline's Generated Answer against a reference Correct Answer and return both a justification and a boolean. A failing grade looks like this:

```xml
<content>
<explanation>The Generated Answer is incorrect. ...</explanation>
<is_correct>false</is_correct>
</content>
```

A passing grade carries `<is_correct>true</is_correct>` instead. This is the LLM judge used in the end-to-end evaluation of the Claude Cookbook's July 2024 RAG guide, whose recorded run assigned the judging to Claude 3.5 Sonnet.